**How far `read:compliance_org_data` reaches: plugins**

`read:compliance_org_data` is a scope granted to a Compliance Access Key, the credential for Claude Enterprise's Compliance API. Its reach extends beyond that API. A key holding it can send requests straight to the read endpoints of the Plugins API, which belongs to the Admin API and holds an organization's plugins and plugin marketplaces. This access lasts only while the Compliance API is on. The Compliance API is not the home of plugin or marketplace data.